# Self-Test: Which History Changes Break Thinking Blocks in the Claude API?

Thinking blocks are the parts of an assistant turn that carry Claude's thinking. On Claude models with preserved thinking, those blocks stay valid only if the content before them is left alone. Decide whether each action below is safe on such a model, then read the answer.

**1. A user fixes a typo in turn 2, and your app overwrites the stored message at turn 15.**
Unsafe. Editing an earlier message invalidates every thinking block that follows it, and the request can get a 400 error.

**2. Your app adds the latest assistant turn to the end of the history, exactly as the API returned it.**
Safe. This is the append-only pattern to follow when migrating to current Claude models.

**3. Your app removes thinking blocks before saving a turn.**
This departs from the rule. Thinking blocks are to be passed back unchanged as part of the turn.

**4. Your app regenerates the system prompt and the tool list before each request, with different content.**
Unsafe. Rebuilding either one has the same effect as an edited message: later thinking blocks become invalid and a 400 error is possible. Mid-conversation system messages, which are system messages placed partway through a conversation, are one of the two features to use instead.

**5. The conversation is long, so your app replaces turns 1 through 10 with a paragraph of summary.**
Unsafe. Summarizing earlier turns in place invalidates all later thinking blocks. Server-side context management is the other feature to use in place of client-side rewriting.